**Claude Opus 5.6 rejects extended thinking**

Claude Opus 5.6, like every Claude 4.7 and later model, does not accept extended thinking, the Claude API mode that spends a fixed `budget_tokens` allowance on thinking. A request with `thinking.type` set to `"enabled"` gets a 400 error from these models. Such requests need adaptive thinking (`thinking.type` of `"adaptive"`) before the model is switched. For the same reason there is no rollback on Claude 4.7 and later: restoring the budget brings the error back.